**DNS lookups as an exit from Claude Managed Agents sandboxes**

Lookups can carry data out of a sandbox pod whenever a Kubernetes network policy opens cluster DNS to every pod. This matters for self-hosted Claude Managed Agents in the two egress modes that restrict sandbox traffic: `closed`, which blocks the internet, and `gateway`, which allows listed hosts through the egress gateway. In either mode, change the cluster-wide DNS policy so that it leaves out sandboxes, which you select by the label `anthropic.com/role: sandbox`.